A vector directory in the `aws-sigv4-suite` fixtures of anthropics/sandbox-runtime, the Anthropic Sandbox Runtime (srt) repository, holds one AWS Signature Version 4 test case spread across five files that share a name:

- `<name>.req`: the raw HTTP request to sign
- `<name>.creq`: the expected canonical request
- `<name>.sts`: the expected string to sign
- `<name>.authz`: the expected Authorization header
- `<name>.sreq`: the expected signed request

The `.sreq` file is present in every vector directory, but the repository's tests do not consume it.